**Spotting files that a Bash command added or removed**

A `PostToolUse` hook that cares about new or removed files, rather than all modified ones, can get them as separate path lists in Claude Code v2.1.335 or later. Both lists are drawn from `changedFiles` and include only the creations and deletions that Claude Code can identify. A list with nothing in it is left out of the input altogether, so the hook should allow for a missing key. Within the public beta `tool_response.bashEditDiff` object, the two arrays are named `createdFiles` and `deletedFiles`.